`ZOOM_MCP_ACCESS_TOKEN` and `ZOOM_DOCS_MCP_ACCESS_TOKEN` are two environment variables of the Zoom Plugin for Claude, holding bearer tokens for the main Zoom MCP server and the Zoom Docs MCP server. Both can use the same value on one condition: a single OAuth token must include the main Zoom MCP scopes as well as the Zoom Docs MCP scopes.